A logistics company routes its `claude-sonnet-5-6` dispatch agent through an open-source gateway. The agent's own code only appends turns, yet the Claude API returns the 400 error "The block is bound to a different conversation."

This error means a preserved thinking block failed the prefix check, which compares the content before the block with what the block recorded. With someone else's proxy or library in the path, the developer compares what that component actually sends with what the agent handed to it, and brings any difference to its maintainer.

A second team at the company has no error, only a hunch that reasoning is being lost, and doesn't use Claude Code. Their method is to capture the request bodies of one conversation, choosing one that includes a compaction or a tool change. They then compare each body with the previous one, setting aside its new turns.